Guiding a workflow run and stopping one are both within a developer's reach in Claude Managed Agents (beta). A workflow run is the execution of a workflow, the program that an agent writes to run many agents and combine what they return. You can guide how the run does the work, for example how it splits the work and what it does when an agent fails. To stop a run, ask the agent to stop it.